In the Anthropic Python SDK, `messages.create` takes `cache_control` as a keyword argument beside `model` and `max_tokens`. Supplying it enables automatic prompt caching, which puts the cache breakpoint on the last cacheable block. Neither `system` nor the message contents have to become block lists; plain strings work. Amazon Bedrock (`bedrock-runtime`) rejects this top-level form with a 400 error.

```python
import anthropic

response = anthropic.Anthropic().messages.create(
    model="claude-opus-5-6",
    max_tokens=1024,
    cache_control={"type": "ephemeral"},
    system="You are a helpful assistant that remembers our conversation.",
    messages=[
        {"role": "user", "content": "I am planning a trip to Lisbon."},
        {"role": "assistant", "content": "Great choice. What would you like to plan first?"},
        {"role": "user", "content": "Which city did I mention?"},
    ],
)
```